**Q: I read `speed: "fast"` on a server-side fallback entry as "prefer fast". Safe to add everywhere?**

A: It's a strict requirement, and adding it everywhere can cost you answers. On a Claude API server-side fallback entry, `"fast"` means the attempt runs fast or doesn't run, with no step down to standard speed. Two failures follow. If the named model has no fast mode, the entire request returns a 400 error. If your fast mode limit on that model is 0, or you've already reached it, you receive the previous refusal in place of an answer.

For "prefer fast", set `speed: "fast"` on the request and leave `speed` off the entry. The attempt then runs fast where it's available and has room, and standard otherwise.